**Q: As a tenant admin in Claude for Government, am I allowed to move a Primary Owner to a different seat tier, and will the activity record show that I was the one stepping in?**

Yes, with one exception. Claude for Government release 2026.11.12.1 let tenant administrators change a Primary Owner's seat tier, unless the organization manages its own billing account. For an organization that manages its own billing account, the ability doesn't apply. The Compliance API records the change as a `user.seat_tier_changed` activity. That activity carries `by_tenant_admin: true` when the change is made by a tenant administrator who isn't one of the organization's Primary Owners.